**Design note: where metadata goes in a cited document block (Claude Messages API)**

*Problem.* An application sends several reports to Claude with citations enabled, a feature that returns the passages behind each claim. Every report has a name, descriptive metadata and a body. Each piece needs a home in the `document` block.

*Decision.* The body goes in `source`, a short name goes in `title`, and the metadata goes in `context`.

```json
{
  "type": "document",
  "source": {
    "type": "text",
    "media_type": "text/plain",
    "data": "Plain text content..."
  },
  "title": "Quarterly report",
  "context": "{\"author\": \"Operations\", \"quarter\": \"Q3\"}",
  "citations": { "enabled": true }
}
```

*Why the body goes in `source`.* Citations draw only on text inside `source`. Both `title` and `context` are optional, and the model receives them, but neither is used as cited content. A fact that users must be able to trace through a citation therefore belongs in `source`.

*Why metadata goes in `context`.* The `title` field has a length limit. The `context` field is the useful place for metadata, written either as ordinary text or as stringified JSON, as in the block above.

*Mapping citations back to reports.* A citation names its document through `document_index`, a 0-based position among all document blocks in the request. The application keeps one ordered list of documents for the whole conversation, because the numbering spans all messages and does not restart with each one.

*Cost.* Turning citations on raises input tokens slightly. The increase comes from additions to the system prompt and from document chunking, the step that splits content into citable units.